A developer building a tool for guesthouse owners needs to separate two requests that sound alike: "lower my price for two slow weeks" and "lower my price." She looks for a sample that models both.

The travel example in Anthropic's anthropics/commerce-agents repository does so in `api/mock_merchant.py`. There, `MockTravelMerchant` is the `MerchantBackend` for the stays in the occupancy fixture, and it works over the same `MockTravel` backend the storefront uses. Analysis is turned off in this backend.

Its two staging operations map onto her two requests. `stage_promotion` is a nightly-rate move for a date window, applied as a rate override, which suits the slow weeks. `stage_price_update` moves the base rate, and the base rate is the catalog price. A discount limited to certain dates therefore belongs to the first operation, and a change to the listed price belongs to the second.